A Claude Code cloud scheduled task is created, for example, when a user adds a repository, a GitHub event trigger, or an API trigger in the scheduled task form. The task type matters to Claude Enterprise organizations that use the Compliance API, because the remote session list, which enumerates cloud sessions, does not return most runs of these tasks.